On Monday morning, an IT lead at a physical therapy chain finds tickets piling up: GitHub is disconnected and several linked tools show as Blocked. Over the weekend, the Primary Owner moved their Claude Enterprise organization from the Claude Code and Cowork (local mode) HIPAA configuration to the unified HIPAA configuration.

The move turned those settings off, and an Owner restores them in Organization settings:

- Network egress: Capabilities > Code execution
- The built-in GitHub integration: Connectors
- "Always allow" for connector tools that make changes: Capabilities > Tool approvals
- Connectors whose terms no Owner had accepted: Connectors, one at a time, accepting the terms and then setting tool permissions again

Before restoring network egress or GitHub, he should review the organization's own network policy. Both can open an outbound path from cloud sessions, and the Business Associate Agreement (BAA) with Anthropic doesn't cover data that leaves through them.